As soon as an administrator enables risk detection in self-hosted Claude Managed Agents, the first review of agent sessions, called a check, begins. Later scheduled checks happen once a day, by default at 6:00 AM UTC, and two checks never run together. To put the daily check and the times in emails in a zone other than `UTC`, supply an IANA time zone in `console.timezone`. The variable form is `CMA_CONSOLE__TIMEZONE`, which doesn't apply on Kubernetes or Docker Compose, where the value goes in the settings file.